Content under review and the rules applied to it sit in distinct parts of the prompt when Anthropic's Python example moderates a batch of user messages with the Claude API. Both parts are built by joining items with newlines, one for the messages and one for the unsafe category names:

```python
unsafe_category_str = "\n".join(unsafe_categories)
messages_str = "\n".join(
    [f"<message id={idx}>{msg}</message>" for idx, msg in enumerate(messages)]
)
```

XML-like tags then mark the boundaries. The individually wrapped messages go inside `<messages>`, and the line-per-category list goes inside `<categories>`.